**Why Claude Whiteboards, Claude Sheets, and Claude Data exist**

Claude Whiteboards, Claude Sheets, and Claude Data, announced on November 10, 2026, let project work remain inside Claude. Anthropic explained the launch by noting that working with Claude on a project often meant moving the output to another tool or program, where Claude had no live access to follow progress and changes. Documents, boards, sheets, and dashboards can now stay in Claude, where a team continues editing them together. When the work is ready, users can bring the outputs directly into tools from Anthropic's partners.